`anyOf` has a rule about its neighbors in Claude structured outputs schemas. If it sits in the same schema object as a keyword such as `type` or `properties`, the Claude API returns a 400 error. Annotations such as `title` and `description` may stay beside it, so this object is fine:

```json
{
  "title": "Discount",
  "description": "A rate or a coupon code",
  "anyOf": [{ "type": "number" }, { "type": "string" }]
}
```

The rule covers JSON outputs and strict tool use. Some rules and limits differ on Claude 5.5 and earlier models.